**`policy/prompt.md` in scan-plugins**

`policy/prompt.md` is the policy prompt bundled with the scan-plugins GitHub Action (anthropics/claude-plugins-community), and it is intentionally minimal. It cites the public Software Directory Policy and Acceptable Use Policy and asks for a pass/fail verdict, without enumerating specific detection heuristics. The action's README advises organizations to maintain a more detailed prompt in a private location, so that detection logic and regression fixtures aren't published alongside the deployed scanner, and to pass it through `policy-prompt`. That prompt should come from a trusted ref, not from the change under review.

```yaml
policy-prompt: .github/policy/prompt.md
```